At an insurance broker on Azure AI Foundry, the cloud team named its deployments `writer-a` and `writer-b`. Both serve Opus models, and the administrator wants the short name `opus` to land on `writer-b` while `writer-a` stays first in the menu.

Claude Desktop on 3P handles this with two attributes of an `inferenceModels` entry. `anthropicFamilyTier` names the Claude tier that a model stands in for: `sonnet`, `opus`, `haiku`, `fable` or `mythos`. A tier alias such as `opus` then uses that model. When several models share a tier alias, `isFamilyDefault` marks the one that the alias resolves to; otherwise it resolves to the first one listed.

```json
[
  {"name": "writer-a", "anthropicFamilyTier": "opus"},
  {"name": "writer-b", "anthropicFamilyTier": "opus", "isFamilyDefault": true}
]
```

Without `isFamilyDefault`, `opus` would resolve to `writer-a`.